**Did the message go through?**

Nadia tests software and often copies text from bug trackers into Claude Code's prompt box in VS Code. Twice today she has seen notices about characters she can't see, and she isn't sure what happened to her text.

The Claude Code VS Code extension shows two kinds of notice about invisible characters, and they mean different things:

- **When sending:** a notice about removed invisible characters means nothing was sent. The cleaned text is back in the prompt box, so Claude hasn't received that message.
- **When pasting:** a message such as `Removed 3 invisible characters from the pasted text` means the text went in without those characters. The count can be a number other than 3.

After the first kind of notice, Nadia still has to send the cleaned text if she wants a reply.